**Q: My Binder Gauntlet Job never started. The pod sat at `Pending` and then the Job ended `DeadlineExceeded`. What happened?**

The troubleshooting table in the Binder Gauntlet cluster guide (anthropics/life-sciences) lists three likely causes: no free GPU of the kind you selected, a node selector or toleration that matches no node, or a namespace quota that is used up. A Job's deadline counts the time spent waiting.

To find out which, run this while the pod is still `Pending` and read the Events section, which names the reason:

```
kubectl --context <ctx> -n <ns> describe pod <pod-name>
```

Then fix the selector or tolerations in `TOOLS.md`, wait for quota, or ask for fewer GPUs at once.